Expecting a free sandbox, the builder of an audiobook blurb generator tells a publisher friend, "Connect your account and hammer it, it's only a trial."

That advice would cost the friend money. With Linked billing on Claude Platform, a beta feature that charges requests to a customer's linked organization, testing is paid with real money. Anthropic charges each test user's organization for the requests you bill to it, exactly as it would for any customer. There is a guardrail: each person who links while the app isn't live has to set a monthly spend cap of $50 USD or less. The builder should tell the publisher up front that trial requests billed to their organization are real charges, and that they will need to choose a monthly cap of at most $50 USD when linking.